**Reference: languages in Claude's voice mode**

Voice mode, the feature for spoken conversations with Claude, supports the same languages on all plans, on Claude Mobile, Claude Desktop and the web. Every language except English is in beta.

**Supported languages**

Amharic, Arabic, Belarusian, Bosnian, Bulgarian, Cantonese, Catalan, Chinese (Mandarin), Croatian, Czech, Danish, Dutch, Egyptian Arabic, English, Estonian, Finnish, French, German, Greek, Hebrew, Hindi, Hungarian, Indonesian, Italian, Japanese, Kannada, Korean, Latvian, Macedonian, Malay, Marathi, Norwegian, Persian, Polish, Portuguese, Romanian, Russian, Serbian, Slovak, Slovenian, Spanish, Swahili, Swedish, Tagalog, Tamil, Telugu, Thai, Turkish, Ukrainian and Urdu.

**Where the setting lives**

| Platform | Path |
|---|---|
| Mobile | Settings > Voice and dictation, then "Language" under Voice mode |
| Web and desktop | Settings > Capabilities, then Voice > Spoken language |
| Web and desktop, if Voice isn't under Capabilities | Settings > General, then Voice > Language |

**How the language is decided**

Before a person has chosen a language, voice mode may start in the language of the device. Once a voice language has been chosen, changing the display language of the app does not alter it. A person who set Polish as the voice language and later displays the app in English still has Polish as the voice language. During a voice conversation, the person can also ask Claude to switch languages.

**Talking with another person**

For an in-person conversation with someone who speaks a different language, live translation on the phone can be used.